**Briefing for supervising professors: the `status` skill of the legal-clinic plugin**

*What it is.* Students in a law school clinic can run `/legal-clinic:status` with the argument `client`, `internal` or `court` to produce a case status summary for that audience. The skill belongs to the legal-clinic plugin in Anthropic's claude-for-legal GitHub repository.

*What controls routing.* Each summary is routed for supervision according to its audience, and the routing follows the clinic's config file:

```
~/.claude/plugins/config/claude-for-legal/legal-clinic/CLAUDE.md
```

*What to expect with court documents.* If your clinic has the formal review queue enabled, every court-ready status report is flagged, meaning that it is marked for review. The skill's stated reason is that these reports are court filings.

*What to expect with internal summaries.* An internal status covers procedural posture, work done since the last check-in, upcoming dates, questions that need your input, and a section titled "Student's assessment." The skill says that it does not replace that last section. The assessment is the student's thinking, and the draft can scaffold it but cannot write it. The internal template carries a note telling the student to revise that section especially.

*What appears at the end.* The skill directs Claude to finish with a next-steps decision tree, which is a short set of possible moves. Five branches are the default: draft the X, escalate, get more facts, watch and wait, and something else. The skill treats these five as a starting point and not a lock-in, so the options are meant to be customized to the summary that was produced.